**`blocked_domains` and `allowed_domains` travel, policies do not**

`blocked_domains` (Java, PHP: `blockedDomains`; C#, Go: `BlockedDomains`) and `allowed_domains` (Java, PHP: `allowedDomains`; C#, Go: `AllowedDomains`) behave differently from other tool settings in a Claude Managed Agents (beta) multiagent session. When a session tools update sets new lists on the web tools of the agent the session runs, every other agent gets them too, from its next turn. Those agents keep their enabled tools and permission policies. Altering those requires updating each agent and then starting a new session.